A newsletter for solar installers has an assistant that retrieves public panel spec sheets from the web and compares efficiency figures. The developer wants Claude to run real calculations on those numbers but has held back, expecting a separate charge for running code.

For this combination the charge went away. On February 17, 2026, code execution on the Claude API became free when used with web search or web fetch. Code execution runs in a sandbox and improves model capability and token efficiency. Because the assistant already retrieves spec sheets with the web fetch tool, it meets the condition, and neither tool required a beta header as of that date.

The exception is standalone use. If the developer later runs code execution without web search or web fetch, the free terms don't apply and its separate pricing does.